**Q: `VaultIDs` is plural. One vault per session, or can I list more? (Managed Agents, Go)**

You can list more. On `anthropic.BetaSessionNewParams`, `VaultIDs` is a `[]string`, so a Claude Managed Agents session accepts a single vault ID or several. A vault is the store for credentials, and each one you attach contains credentials for the MCP server URLs that the agent declares. The single-vault form looks like this:

```go
session, err := client.Beta.Sessions.New(ctx, anthropic.BetaSessionNewParams{
    Agent:         anthropic.BetaSessionNewParamsAgentUnion{OfString: anthropic.String(agent.ID)},
    EnvironmentID: environment.ID,
    VaultIDs:      []string{vault.ID},
})
if err != nil {
    panic(err)
}
```

To attach a second vault, add its ID to the same slice. Managed Agents is a beta feature, reached through `client.Beta` in the Go SDK.